**`omitted_files`**

`omitted_files` is the list in `files.json`, the index of a Claude Compliance API Artifact version ZIP, that names the version's files left out of the archive, each with `original_path`, `sha256`, `size_bytes` and `mime_type`. Some Artifacts are made from an Artifact type, itself an Artifact holding files shared by everything made from it, such as the app that displays every Slides deck. Those shared files can be omitted when an organization other than the Artifact's owns the type, as Anthropic does for its built-in types, or when the type has access rules the API does not recognize. Other files the version points to in another Artifact can be omitted too.